Signed URLs and large Go module downloads can fail in Claude Tag channels where a Google service-account connector is on, because its **Allowed websites** value, `*.googleapis.com`, includes Cloud Storage. If Claude has no need for the connector there, the admin should list just the required Google API hosts. The field sits in a form that also takes a name (such as `Google Workspace`), the credential type **GCP access token (with Service Account Key)**, and Google Cloud Console's JSON key file as **GCP service account key (JSON)**, all saved with **Connect**. The form opens from **Organization settings > Claude Tag > Claude's connectors**, then **Add**, then **Custom connector**.